Every Google Cloud customer's storage requests can go to `storage.googleapis.com`, and `s3.us-east-1.amazonaws.com` likewise serves every AWS customer. For an admin of Claude Tag's federated agent access, listing such a shared host selects a service for Claude to call, while saying nothing about whose account or project is on the other end. That is the boundary of what a cloud connection's allowed hosts list can control.